A TypeScript developer maintains a recipe-planning app that streams answers from Claude on Amazon Bedrock (`bedrock-runtime`) through an earlier Anthropic SDK version. To credit requests to each grocery partner, he intends to pass the `body` option with a single field in it.

The field is `user_profile_id`, the ID of the user profile that attributes a request to an end customer, and earlier SDK versions need it added by hand. His plan would drop the rest of the request, though. In the TypeScript SDK, `body` replaces the whole body, and `MessageCreateParams.FromRawUnchecked()` does the same in the C# SDK. Both require every field of the request alongside `user_profile_id`.

In any SDK language, the other fields should stay as they are. The SDK builds the URL from the body's `model` and, for a streaming call, from `stream: true`. His replacement body must therefore keep both of those.